**Q: Does the Claude for Government Admin Console give any heads-up before it signs me out? I tend to leave it open while I'm in meetings, and I hate hunting for the page I was on.**

It does. Release 2026.11.24.1 added a warning before a browser session ends, both in the Admin Console and on the account pages. When the idle timeout is near, the warning includes a **Stay signed in** button, which you can select to keep going. The same release addressed your second complaint: if the session does end, signing in again returns you to the same page, so you don't have to find your way back to it.